Building an issue tracker, Nadia wants to store projects and their issues in one DynamoDB table and is unsure how to write that down for a coding agent. The `database_design` part of `BUILD_PLAN_TEMPLATE.md`, in the archived repository anthropics/riv2025-long-horizon-coding-agent-demo, tells her what to supply. For DynamoDB, it asks for the table name, partition key (PK), sort key (SK) and GSIs. For SQL databases, it asks for tables, columns, relationships and indexes. Either way, the plan should include access patterns, meaning how the data will be queried.

For a single-table design like Nadia's, the template adds a tip: define the PK/SK patterns for each entity. Its example is:

```
PK=PROJECT#id, SK=ISSUE#id
```

She would write out such a pattern for every entity that her tracker keeps in the table.